**Create External Key: what comes back on success?**

In the Claude API, a successful `POST /v1/organizations/external_keys` returns HTTP 200 and an object whose `type` is `"external_key"`. That object describes the new external key config, your organization's record of a KMS key. Its other fields are `id`, `attachment`, `created_at`, `display_name`, `geo`, `provider_config`, `updated_at` and `user_profile_id`.

The `id` is a tagged value starting with `ekey_`, for example `ekey_01SDCCSbTxrXDpWc1phhtcfK`. On Claude Platform on AWS it can instead be an AWS KMS key's ARN, so don't write a parser that insists on the prefix. Both `display_name` and `user_profile_id` may be null: the first when no name was set, the second when the key isn't bound to a user profile.